**Reload first, and keep the attestation**

A page reload followed by another attempt is the opening step when a notice is already visible on an attestation and the **Attest** button in the dialog box is unavailable. Clearing the attestation should be avoided. These signs on the Security posture page in claude.ai identify the message "This attestation may have a comment that couldn't be loaded.", which shows up before any save is attempted.